People who want chats, artifacts, projects and apps grouped under headings they choose can arrange that in Claude's sidebar. Dragging an item onto the group places it there, and "Move to section" in the item's "···" menu does the same without dragging. These groups are called Sections, and they belong to the new look for Claude on the web and Claude Desktop, a beta arriving gradually for Free, Pro, Max and Ultra accounts.